**Q: What's the order of steps in Claude for Manufacturing onboarding?**

The onboarding skill runs 12 steps. Step 1 is the systems interview and the test of the four supported connectors. Step 2 is the bulk document drop. Step 3 covers the export folder and dropped files, each confirmed one at a time. Step 4 is the time interview, with a shared event cross-checked for clock skew. Steps 5–9 capture vocabulary, sites, capability and machining data, standards and templates. Step 10 takes commercial rates, which are internal-use only and shown once for a yes. Step 11 shows the profile, writes it on approval, renders the config page and gives the gaps list. Step 12 reports connector options for every named system outside the four supported ones.